**Q: We've been using Claude through Bedrock. Does the Claude Platform on AWS replace it?**

It does not. When Anthropic announced the Claude Platform on AWS on May 11, 2026, it said Claude remains available on Amazon Bedrock. AWS customers can build on Claude models through either path. Anthropic says the two differ in who operates the service and which features are available. The Claude Platform on AWS is operated by Anthropic, offers all native Claude API features from day one, and processes data outside the AWS boundary. Claude on Amazon Bedrock keeps AWS as the data processor and operates within the AWS boundary.